**I run marketing for several product lines, and I understand the Bluefish plugin's data can feed actual deliverables in Claude, compared line by line. Have I got that right?**

Yes. According to its listing in the Claude marketplace, the Bluefish plugin's data can be used in Claude to build three kinds of output: content briefs, campaign recommendations and executive reports. The listing says these can be benchmarked by channel, product line or audience, so your product-line comparison is one of the three options it names. The input for this work is what the listing calls the "signal", meaning the information about why a brand's visibility, favorability and accuracy moved, which sources drove the change and where competitors are gaining.